Where is my agent's ID? For Claude Managed Agents provisioned with the `ant` CLI, that depends on how the agent was made. One created ad hoc with `ant beta:agents create <<'YAML'`, and revised with `ant beta:agents update --agent-id ... --version N`, has an ID that you note down yourself. One synced from a file by `ant apply` is listed in `claude-lock.json`, and `jq -r '.resources["./agents/summarizer.md"].id' claude-lock.json` reads it. The key inside `resources` must match the path shown in the plan.